**Debug logging across Zoom SDKs: a comparison**

Each Zoom SDK shown in the testing guide of the Zoom plugin for Claude, found in the partner-built folder of Anthropic's knowledge-work-plugins repository, turns on detailed logs in its own way.

| SDK | Where the switch goes | Setting |
|---|---|---|
| Meeting SDK Web | Option passed to `client.init()` | `debug: true` |
| Video SDK Web | Separate call after initialization | `ZoomVideo.setLogLevel('debug')` |
| Video SDK on iOS and Android | Property of `ZoomVideoSDKInitParams` | `enableLog = true` |

With the Meeting SDK for Web, the client comes from `ZoomMtgEmbedded.createClient()`, and the flag sits beside options like `zoomAppRoot` and `language`:

```javascript
const client = ZoomMtgEmbedded.createClient();

client.init({
  debug: true,  // Enable debug logs
  zoomAppRoot: document.getElementById('meetingSDKElement'),
  language: 'en-US',
});
```

The Video SDK for Web example keeps logging out of `init`. It passes `'en-US'`, `'CDN'` and four options, then sets the log level:

```javascript
const client = ZoomVideo.createClient();

await client.init('en-US', 'CDN', {
  enforceMultipleVideos: true,
  stayAwake: true,
  patchJsMedia: true,
  leaveOnPageUnload: true,
});

ZoomVideo.setLogLevel('debug');
```

On the native side, the Swift and Kotlin examples set the same two properties. `enableLog` switches on verbose logging, and `logFilePrefix` names the log files, with "videosdk_debug" as the example value:

```swift
let initParams = ZoomVideoSDKInitParams()
initParams.enableLog = true
initParams.logFilePrefix = "videosdk_debug"
```

```kotlin
val initParams = ZoomVideoSDKInitParams().apply {
    enableLog = true
    logFilePrefix = "videosdk_debug"
}
```